# Help Desk Reply: Automating a New Team's Plugin Marketplace

**Ticket.** "The design team keeps plugins in a Git repository. Can a script set up the marketplace, decide who gets the plugins, and undo a teammate's sharing of a personal plugin?"

**Reply.** The Plugins API for Claude Enterprise can do part of this, so here is each request in turn.

*Setting up the marketplace.* A script cannot do it. Marketplaces are created, connected to repositories and deleted in claude.ai. What a script can do is check the content beforehand, using `POST /v1/organizations/plugin_marketplaces/validate_repository` or `POST /v1/organizations/plugin_marketplaces/validate_archive`.

*Deciding who gets the plugins.* This part can be scripted at two levels. For the marketplace as a whole, call `GET /v1/organizations/plugin_marketplaces` to find its ID, then `POST /v1/organizations/plugin_marketplaces/{marketplace_id}` to set the default installation setting for its plugins. A `GET` on that ID path looks the marketplace up. For a single organization-owned plugin, `POST /v1/organizations/plugins/{plugin_id}/installation_settings/{target}` sets who can use it, either across the organization or for one group such as the designers. Send `DELETE` to the same path to remove either kind of setting, and read the current state with `GET /v1/organizations/plugins/{plugin_id}/installation_settings`.

*Undoing a teammate's sharing.* The API offers no call for that. Installation settings apply to plugins the organization owns. When a member shares their own plugin, the API records this under a separate resource called shares, and its only endpoint is the read-only `GET /v1/organizations/plugins/{plugin_id}/shares`. A script can tell you who received the plugin, but it cannot change the list.